`CLAUDE_CODE_DISABLE_MCP_TASKS` is an environment variable in Claude Code, Anthropic's agentic coding tool, that turns MCP tasks off when set to `1`. An MCP task is a tool call that an MCP server runs as a task; Claude Code moves it to the background and tells Claude the result when it finishes. Version 2.1.319 changed MCP tasks to work in the terminal without feature-flag fetching, which covers Bedrock, Vertex, Foundry, LLM gateways and `DISABLE_TELEMETRY`.

```
CLAUDE_CODE_DISABLE_MCP_TASKS=1
```